**Q: Where can Claude Managed Agents use MCP servers? Asking before we commit to a cloud.**

Three platforms list MCP connector support for Managed Agents: the Claude API, Claude Platform on AWS, and Claude Models on Google Cloud (Anthropic managed). On all three it is a beta feature and covers all models. Microsoft Foundry is the exception, because the only API it lists for the MCP connector is the Messages API, also in beta for all models. The choice affects your design. In Managed Agents you declare Model Context Protocol (MCP) servers on the agent, whereas on Foundry you would pass `mcp_servers` and a matching `mcp_toolset` in `tools` on each Messages API request.